**`.header("anthropic-version", ...)` on Bedrock calls in Rust**

`.header("anthropic-version", ...)` is added to the call when the Claude API Rust SDK targets Claude 4.6 or earlier on Amazon Bedrock. Pinning an older SDK version is not an option, because no older Rust release exists for that purpose. The value is `"bedrock-2023-05-31"`, except with the `bedrock_mantle` module, where it is `"2023-06-01"`.

```rust
.header("anthropic-version", "bedrock-2023-05-31")

// with bedrock_mantle:
.header("anthropic-version", "2023-06-01")
```